# Briefing: the VeriActa plugin for Claude

VeriActa is a legal plugin listed in the Claude marketplace at claude.com/marketplace/plugins/veriacta, where it is offered through an "Add to Claude" button. Its listing summarizes it in one line: "Official EU and national law for AI assistants: cited provisions as in force on any date."

That description makes three claims. The material is official law, drawn from both the European Union level and the national level. The law comes as provisions, meaning individual parts of a legal text, and they carry citations. Finally, a provision is given in the form that applied on a chosen date, which need not be the present day.

## What the plugin contains

Two components make up the plugin, and their names differ only in the capital letter:

- **Veriacta** is the connector, the part that links to an outside service. It connects to veriacta.ai.
- **veriacta**, written in lowercase, is for answering questions about the law of European countries and of the EU.

## Where it applies

The description of the lowercase veriacta component introduces its list of countries with the word "today", so the list reflects current coverage as the listing reports it. In addition to EU law, the countries named include Poland, Spain, Germany, Denmark, the Netherlands, Ireland, Finland, France, Sweden, Italy, Czechia, Estonia and Slovakia. These thirteen are among the countries covered and should not be read as the complete set.